**Q: A regular AI chatbot already answers my biology questions pretty well. What would Claude Science do that it doesn't?**

Anthropic draws the line at carrying out the work. According to Anthropic, general AI assistants can discuss and write about scientific topics, but they typically can't run a pipeline, navigate scientific databases, orchestrate cluster jobs, or keep track of what happened in a previous session. Claude Science, by Anthropic's description, manages compute environments, generates interactive artifacts, and saves provenance on every result. Provenance is the record of how a result was made, including the exact code and the environment that it ran in.